An agent that calls tools over many rounds may need the same nudge before a given step, such as "Request independent reads in one turn." On the Messages API, the application delivers it by adding a system message after the `user` message holding the `tool_result` blocks, once for each round in which the model should read it. Setting `clear_at: "next_user_message"` on that message makes it a turn-scoped system message, and this reminder pattern is its main use. The beta header `mid-conversation-system-clear-at-2026-08-21` is required.